**Q: Creating a memory through the API from my sandbox returns 403. Wrong key?**

A different key will not fix it if the sandbox is a `limited` cloud sandbox. In the Claude Managed Agents beta, Claude API calls from such a sandbox get 403 when they create, update or delete memory stores or memories, archive a memory store, or redact a memory version. The result is the same for a key from the session's organization and for a key from another organization. This restriction is already active, ahead of the staged rollout of other errors that begins on December 14, 2026.